Visitors at a museum point their phones at an exhibit label, and a guide app calls the Claude API for a few paragraphs of background. The app holds the reply until it is complete, with an animated hourglass as cover, and many visitors wander off before the text appears.

Streaming fits any request like this one, where a person is waiting to read the output. It lets the visitor start at the first visible output instead of the last, so the opening sentence is readable while the rest is still being written. Streaming changes how long the wait feels more than how long it is, so the developer measures the time until the visitor first sees anything and runs the quality eval. If the model thinks first, the stream can still open with seconds of nothing; the `display` field on the thinking configuration decides what streams then.